**Current information and data analysis in an Apple app**

An app on an Apple platform that needs up-to-date information from the web, or needs code run to analyze data, can get both from Claude. Anthropic said on June 8, 2026 that web search and code execution are things Claude can do when a developer hands off to it. The route for that handoff is Anthropic's Swift package for Apple's Foundation Models framework.